**Reading a skill scan override record**

Whether a skill version was allowed despite its security scan or lost that allowance is shown by `action` ("allowed", "revoked", "unspecified"), and `revocation_reason` takes "admin", "superseded" or "unspecified". The affected version, as reported by the scan, is `skill_version`, alongside `scan_id`. To identify the skill, use the optional `skill_name`, its SKILL.md name, or `skill_id`, which is null after a failed lookup. Also optional are `allowed_at`, `allowed_by_user_id` and `scan`. These fields belong to `claude_skill_security_scan_override_updated`, which the Claude API returns from `GET /v1/compliance/activities` for skills that do not work as plugins.